Can a client see the text of a Claude Managed Agents reply while the model is partway through writing it? It can, because the session event stream can include live previews of the agent's response text during generation. These previews are known as event deltas. They concern response text specifically, and the place to receive them is the event stream of the session.